An internal tools team at a furniture manufacturer is building an IT dashboard for the company's Claude Enterprise organization. They want analytics, a view of access groups and roles, and spending caps on one screen, and they assumed that each would need hand-written HTTP calls.

Current Anthropic SDK releases have endpoints for Claude Enterprise organizations under `client.beta.organization`:

- `.analytics` for the Claude Enterprise Analytics API
- `.rbac_groups` and `.rbac_roles` for RBAC (role-based access control) groups and roles
- `.spend_limits` for spend limits

The dashboard's three panels map onto those accessors, so the groups panel, for example, starts from `client.beta.organization.rbac_groups`. The team should use a current SDK release. They also need the right credential: a Claude Enterprise organization calls these endpoints with a scoped key that the primary owner creates in claude.ai with matching scopes, rather than an `sk-ant-admin` key.